**What's the right exit condition when tailing Claude Managed Agents events in Java? And when an idle event says `requires_action`, is that where I send my approvals?**

Exit on idle only when the stop reason is something other than `requires_action`:

```java
if (event.isSessionStatusIdle()) {
    if (!event.asSessionStatusIdle().stopReason().isRequiresAction()) break;
}
```

A `requires_action` stop reason means that the session is waiting on your client, so the loop keeps streaming. As for approvals, the idle event is the wrong place for them. Each paused call is answered at its own event, for example in the `event.isAgentToolUse()` or `event.isAgentMcpToolUse()` branch when the evaluated permission is `ask`. The idle branch only decides whether to leave the loop over `client.beta().sessions().events().streamStreaming(session.id())`.